A library's booking agent, written with the TypeScript Agent SDK, has a harmless `search_catalog` tool on an in-process MCP server named `library`. The developer wants it to run without approval. He added a per-tool policy entry with `permission_policy: "always_allow"`, yet nothing changed.

That entry is an `McpServerToolPolicy`, an item in the server config's `tools` list (Agent SDK v0.3.301 or later, Claude Code v2.1.301 or later). Although its type accepts `"always_allow"`, the value is ignored on an in-process server. The values that act there are `always_ask`, which requires approval, and `always_deny`, which blocks calls.

Pre-approving a tool is the job of the `allowedTools` option. He removes the policy entry and lists the tool by its prefixed name:

```typescript
const options = {
  mcpServers: { library },
  allowedTools: ["mcp__library__search_catalog"]
};
```